**Worked example: returning to a long conversation in Claude Code 2.1.304**

A developer on the Max plan goes back to a refactoring conversation that has been inactive. Four changes from Claude Code 2.1.304 show up along the way.

*Resuming.* Picking the conversation up again would use a noticeable share of her 5-hour usage limit, so Claude Code shows a warning. This warning was added for Pro and Max plans, and it offers two choices. She can resume anyway, or she can start a new conversation, in which Claude can look up the previous one if she refers to it. She resumes.

*Compaction.* Later the conversation is compacted into a summary. Claude is sent the skill list again afterwards. She presses Ctrl+O for the transcript view and finds that the compaction summary names the tools called earlier. When she edits one skill and runs `/reload-skills`, only that changed skill is sent, since the command now sends just new or changed skills.

*The fast mode dialog.* On Opus 5.5 she runs `/fast`. The dialog title no longer carries the "(research preview)" label, which this release removed.

*Background work.* She moves to the VS Code extension, where a background sub-agent runs. The chat shows it as one status line under its Agent card, where earlier versions streamed every step. To read what the sub-agent did in full, she opens `/tasks`, which keeps the whole transcript.